**Our tutoring bot's system prompt has an answer key it mustn't give away. We just switched to our own compaction `instructions`. Did we lose anything?**

Possibly. On Claude Opus 5.6 and Claude Sonnet 5.6, the default prompt for on-demand compaction (Claude API beta, header `compact-2026-09-04`) handles this. It tells Claude to omit values that your system prompt or system messages mark as not to be revealed, to keep the rule guarding each value, and it permits including what the user shared. Custom `instructions` replace that default entirely, so write those directions into your version: leave out the answers, retain the rule against revealing them, and allow the student's own input.

Even then a summary may contain a confidential value, so keep it away from students and other end users.